**`between_tools` versus adaptive thinking: the memo test**

The Claude Cookbook (November 2, 2026) had Sonnet 5.5 at `high` effort write a claim adjudication memo with `between_tools` and with adaptive thinking. `between_tools` put text on screen in 0.5s versus 15.8s and finished in 23.2s versus 33.9s, 10.7 seconds sooner. Only 3 of 5 decisions were right, against 5 of 5. On reasoning-heavy tasks a user waits on, the setting can limit time to first token (TTFT) and time to last token (TTLT), as long as accuracy is checked on your evals.